On Monday a developer at a used-textbook exchange returned to find that a security sign-off had lapsed over the weekend, with her question to Anthropic still unanswered. She wondered whether the hidden note attached to it was lost, and whether the lapse had at least unblocked saving.

The answer to both is no. On the Security posture page in claude.ai, waiting for an answer about a comment-related refusal does not hold back an attestation's end date. When that date arrives, the attestation ends. Anthropic nevertheless keeps storing the attestation and its comment. The refusal also carries on, because the arrival of the end date does not end it. Clearing the ended attestation would delete its comment with no way to undo it, so she should leave it in place and continue with her Anthropic account team.